`safeguards_storage` may be named in the message of a partly saved Admin API workspace request for Enterprise Frontier Safeguards (beta) on Claude Platform, with an instruction to set it to `none` first. Do that, then send your original request again unchanged. The spelling varies by SDK language: Java and PHP use `safeguardsStorage`, while C# and Go use `SafeguardsStorage`.